**One configuration for Windows, macOS, and Linux helper paths**

A company with mixed devices installs its token helper at different paths, yet may deploy a single Claude Desktop on 3P configuration to all of them. In the managed MCP server's entry, the top-level `headersHelper` carries the Windows location, and JSON requires every backslash in it to be written twice. The macOS path goes under the `darwin` key and the Linux path under `linux`, both inside `platformOverrides`:

```json
{
  "name": "ticketing",
  "transport": "http",
  "url": "https://tickets.example.corp/mcp",
  "headersHelper": "C:\\Program Files\\Corp\\corp-sso-token.exe",
  "platformOverrides": {
    "darwin": { "headersHelper": "/opt/corp/bin/corp-sso-token" },
    "linux": { "headersHelper": "/opt/corp/bin/corp-sso-token" }
  }
}
```